**The owner presses the button**

Letting Claude start a vendor payment through a connected tool might save about two minutes, and Anthropic's Small Business plugin judges that saving to be worth less than keeping the owner in control of the step. The business owner therefore executes payments personally, in their bank or ledger, even when a connector would technically permit Claude to initiate them. Claude's part is limited to staging bills and proposing what to pay. The skill that carries this instruction is ap-processor.